**Q: I'd like to try the Redis session store example from the Claude Agent SDK TypeScript repo before I commit to it. Do I need Redis running just to see the tests pass?**

Not for the unit tests, which use a mock. Live conformance tests need a real Redis, and the end-to-end demo also needs `ANTHROPIC_API_KEY`.

```bash
cd examples/session-stores/redis
npm install                # or: bun install
npm test                   # mock-backed, no Redis needed

docker run -d -p 6379:6379 redis:7-alpine
SESSION_STORE_REDIS_URL=redis://localhost:6379/0 npm run test:live

# requires ANTHROPIC_API_KEY
SESSION_STORE_REDIS_URL=redis://localhost:6379/0 npm run demo
```

The demo runs a `query()` call and then resumes the session, so you see a full round-trip through the `SessionStore`, the SDK's interface for external transcript storage. The S3 and Postgres examples follow the same pattern, and the header of each `demo.ts` lists the matching `docker run` command and environment variables.